**Can I choose my own session ID, like `ticket-42`?**

*I'd like my Python Agent SDK sessions to carry IDs that my app assigns. I also planned to pass the ID together with `resume`.*

You can assign the ID, but not that string. The `session_id` field of `ClaudeAgentOptions` (default `None`) replaces the auto-generated ID with yours, and the value must be a valid UUID.

```python
import uuid
from claude_agent_sdk import ClaudeAgentOptions

options = ClaudeAgentOptions(session_id=str(uuid.uuid4()))
```

Your second plan has a restriction as well. `session_id` can't be combined with `continue_conversation` or `resume` unless `fork_session` is also set. To reopen an existing session, pass its ID in `resume` and leave `session_id` unset.